A customer support desk pages a supervisor whenever its agent declines something. One evening a single decline, made while several refund approvals were pending, pages her three times.

The desk runs on Claude Managed Agents (beta) with async tools, in which scripts make the agent's tool calls and a call can wait on your answer. After a refusal, the idle event with `requires_action` reports the refusal in `stop_details`, even when the refusal gave no category or explanation. In Java and PHP the field is `stopDetails`, and in C# and Go it is `StopDetails`.

Later idle events can repeat the same refusal until the next model request. The thread can go idle again with no response from the agent, for instance after one of several approvals is answered. The paging code shouldn't count each such event as a new refusal.